**Q: Someone told me Optiver squeezed about two years of developer work into two or three months with Claude. Is that accurate?**

Yes, for a specific class of work. Anthropic's case study on the trading firm Optiver says Claude reduced developer time on certain large-scale exchange connectivity projects from about two years to 60 to 90 days. Exchange connectivity is the software that links Optiver's systems to the exchanges it trades on. The comparison is with a year earlier: work on building and maintaining connectivity that would then have taken about two years of developer time now takes 60 to 90 days.